**A colleague told me Claude is only usable in the big languages and falls apart on anything with little text online. True?**

That overstates it. Claude reads input and writes output in most world languages that use standard Unicode characters, and this multilingual support is available on every Claude model. Your colleague is right that quality isn't uniform: performance varies by language and is particularly strong in widely spoken ones. The part about falling apart is mistaken, because Claude keeps meaningful capabilities even in languages with fewer digital resources. "Most" languages is not "all" languages, though, and the level you get depends on the language, so try Claude on samples in the one you need before building on it.